"It knows a lot about bees, so why doesn't it know my hives?" A hobbyist building an apiary journal on the Claude API is puzzled that Claude answers general beekeeping questions but cannot refer to last week's inspection notes, which the app never sent.

Two different things are involved. One is the large corpus of data the model was trained on. The other is the context window: all the text the model can reference when generating a response, including the response itself. The context window works as a "working memory" and is distinct from the training corpus.

For Claude to use the inspection notes, the app has to put them in the request, for example in the system prompt or in `messages`. They then count toward the context window. Since the reply occupies the same window, the app must leave space for it.